The `pause_turn` branch is the first stop-reason test in Anthropic's sample manual tool loop for the Claude Go SDK, a loop in which your own code calls `client.Messages.New` and runs the tools. It matches `anthropic.StopReasonPauseTurn`, the value reported when a server-side tool has reached its iteration limit. The branch ends in `continue`, which sends the request again so that the turn proceeds. On that pass no client tool runs and no tool-result message is added.

```go
if resp.StopReason == anthropic.StopReasonPauseTurn {
    pauses++
    if pauses > 5 {
        log.Fatal("turn still paused after 5 resumes")
    }
    continue
}
```